The hours-ladder reference of the quote-build skill, in the Claude for Manufacturing plugin, makes a claim and a caveat about the operation record, the per-operation data kept with each quote. It says the record is enough to compare estimates against the actuals when the job closes, by part, revision and operation. It also says that the comparison itself is not built yet.